`sessionStatusLine` in Claude Desktop on 3P (since 4.4212.0) runs a local program and displays its output above the message box under fixed rules. Claude shows the first non-empty line, up to 200 characters. ANSI codes 31 to 36 and 91 to 96 set the color. The program has 10 seconds and 64 KiB of output to work with, and Claude stops it once it passes either limit.